Cache diagnostics has two data handling statuses on Claude Platform, and both cover `/v1/messages` requests that include `diagnostics`. For zero data retention (ZDR), the feature is "Eligible (qualified)", and restrictions apply to Covered Models. For HIPAA, it is not eligible. Prompts and Claude's outputs are not stored, while a fingerprint of cryptographic hashes and token-count estimates is kept briefly for comparing the next request.